An engineering manager at a small logistics firm is reviewing how an assistant would handle his team's Zoom requests. His worry is that a simple question will drag in every piece of Zoom guidance at once.

The routing reference "Interview Answer: Routing with zoom-general", part of the partner-built Zoom plugin for Claude in the anthropics/knowledge-work-plugins repository, sets out two opening steps that address this. Step one classifies the query inside the `zoom-general` skill along three lines: product intent, platform and integration pattern. Step two routes the query "to the minimum specialized skills", meaning the smallest set that covers the work. A request that concerns only authentication scopes, for example, maps to `zoom-oauth`, while skills for unrelated topics such as `zoom-video-sdk` or `zoom-rtms` stay out of it. Classification comes first, and the selection of skills follows from it.